**I attached files to a request with the code execution tool, and Claude answered without running any code. That uses no execution time, right?**

It does use execution time, if your request is billed that way. On the Claude API, code execution is billed by execution time when the request includes neither `web_search_20260209` (or later) nor `web_fetch_20260209` (or later). In that case, including files means execution time is billed even if the tool is never called.

The reason is that the files are preloaded onto the container used for code execution. When you estimate usage against your organization's 1,550 free hours per month, include requests that carried files, whether or not any code ran.